`name`, `description` and `input_schema` are the three main parts of a complete tool specification for the Claude API, where a tool is a function that Claude can call.

- `name` is a clear, descriptive label for the tool, such as "get_weather".
- `description` explains what the tool does, when to use it, and what it returns.
- `input_schema` holds the actual JSON schema that describes the function's arguments.

The JSON schema is therefore one piece of the specification, sitting beside the name and the description.